One cheat-sheet line is what a consultant wants for three clients (an orchestra, a courier and a plant nursery), each running a Claude Enterprise MCP tunnel with its own certificate authority (CA). Rerunning setup differs by deployment tool, so it takes three lines.

- **Helm:** leave the release installed and apply the change with `--set setup.force=true` after `-f values.yaml`. A failed first install or failed upgrade has its own fix instead.
- **Argo CD:** set `setup.skip: false`, start a full sync, then return `setup.skip` to `true`.
- **Docker Compose:** no token is needed, so run this on the first host, from the deployment directory. With a newly issued setup token, use the token-prompting command instead.

```bash
docker compose run --rm -T setup
```

Keep the `mcp-tunnel` Secret or `data/`. Research preview tunnels need release 3.0.0 or later.